**Moving the pr-review-crew approval check to your own GitHub App**

A repository using Anthropic's pr-review-crew quickstart may want its approval check, `review-crew / people`, set by an app that ordinary workflows cannot act as, since every workflow in a repository runs as the same GitHub Actions app. The quickstart meets that need by handing the check to a GitHub App that the repository owner makes. To add the workflow, copy `ci/gate.yml` into `.github/workflows/`. The CI README calls this arrangement the hard gate, and its workflow file is `gate.yml`.